**Pointing Claude Code at a different Amazon Bedrock URL**

Teams that run Claude Code on Amazon Bedrock sometimes use a custom Bedrock endpoint or send traffic through an LLM gateway. Replacing the Amazon Bedrock endpoint URL for those cases is done with the environment variable `ANTHROPIC_BEDROCK_BASE_URL`. The Amazon Bedrock Mantle endpoint has its own override, so changing the Mantle URL means setting `ANTHROPIC_BEDROCK_MANTLE_BASE_URL`, as in this example with a placeholder address:

```bash
export ANTHROPIC_BEDROCK_MANTLE_BASE_URL="https://mantle.example.com"
```